A file can reach Claude without passing a read check if a user mentions it as, say, `@src/utils/auth.js`. Claude Code adds the content itself and makes no tool call, which means `PreToolUse` hooks never execute for that file. A setup that depends on such hooks to govern Claude's reading therefore needs an extra step: either block the particular paths, or turn off file inclusion for `@` references.